How many words fit in one million tokens depends on which Claude model is counting. The figure is about 750k words for models earlier than Claude Opus 4.7, and roughly 555k words (around 2.5M Unicode characters) for models on the newer scheme. That newer scheme is the current tokenizer, first introduced with Claude Opus 4.7, so word estimates made for older models overstate what fits under it.